For a poetry workshop app on iPad, the developer wants "your credentials failed" kept apart from "the request was rejected." Looking through Apple's error cases turns up nothing for either.

Claude for Foundation Models, the beta Swift package that provides Claude through Apple's Foundation Models framework on the OS 27 betas, reports authentication failures with its own `ClaudeError` type. The case is `.missingCredential`, or `.attestationFailed` when the app authenticates with App Attest, Apple's service for proving that a build is genuine.

```swift
do {
  let response = try await session.respond(to: prompt)
  print(response.content)
} catch ClaudeError.missingCredential {
  // Prompt for a Developer API key.
} catch ClaudeError.attestationFailed {
  // App Attest authentication failed.
} catch {
  print(error.localizedDescription)
}
```

Invalid request, permission and other unmapped API errors have a type that isn't public. Only the general `catch` can handle them, and `localizedDescription` holds the API's message. Transport errors reach that clause too.